**Q: My lead says marking our tool handlers as async is how you switch on Claude's "async tools." Is he right?**

He is mixing up two unrelated things that share a word. Async tools is the name of a Messages API feature that lets Claude keep working while a slow tool runs. An async function is a construct in your application code. In the Claude Python SDK, for example, a tool for the async client uses `@beta_async_tool` with `async def`.

Defining a tool function as async has no connection to the API feature. The SDK tool runner (beta), the helper that automates the tool-calling loop, doesn't support async tools, so Claude waits for each result however your function is declared. Using the API feature means writing the loop yourself.